**`billing_policy` field validation**

`billing_policy` holds the `bill_to` setting, with values such as `"user_profile"` and `"self"`, on Claude API requests in Claude Platform linked billing (beta). If one of its fields is missing or invalid, the request fails with `400 invalid_request_error`. No error code accompanies this response. Correct `billing_policy` and send the request again, keeping the `user-profiles-billing-2026-10-01` beta header that any request with `billing_policy` requires.